A consultancy ships the same elevator-maintenance agent to two clients, one on Amazon Bedrock and one on Amazon Bedrock (bedrock-runtime). The developer wants a single model choice that lets the agent think over each fault log before requesting another, on either platform.

That behavior is interleaved thinking, on by default in the Messages API as part of adaptive thinking. Ten models have it available through the Messages API on both Bedrock platforms:

- Claude Fable 5.1 and Claude Fable 5
- Claude Mythos 5.1
- Claude Opus 5.5, 5, 4.8 and 4.7
- Claude Sonnet 5.5 and Claude Sonnet 5
- Claude Haiku 5.5

Choosing from this overlap, for instance Claude Opus 5.5, covers both clients. The agent should be built on the Messages API, because neither Bedrock platform lists Managed Agents for interleaved thinking.